A food bank's developer notices that the volunteer-matching agent can launch jobs that start many other agents, although nobody switched such a thing on. These jobs are dynamic workflow runs, and a self-hosted Claude Managed Agents server allows them from the start: `workflows.enabled` (`CMA_WORKFLOWS__ENABLED`) defaults to `true`.

Setting `workflows.enabled: false` in the server's settings file stops agents from starting workflow runs. It has a second effect that can take a product down: agents that have workflows then can't start sessions. The developer should find out which agents have workflows before making the change, since the matching agent may be one of them.

If the worry is only the size of the jobs, a smaller step is to leave workflows on and lower a limit such as `workflows.max_agents_per_run`, which defaults to `1000`.